**What's an MCP tunnel for in Claude Managed Agents, and can I just turn one on?**

An MCP tunnel lets the agent reach a private MCP server, such as one in front of an internal ticket system or a company wiki. It matters because Anthropic, rather than your worker (the program that runs tool calls in a self-hosted sandbox), connects to the agent's MCP servers. A tunnel works with either environment option, the Anthropic-run cloud environment or a self-hosted sandbox. You can't enable it on your own yet: MCP tunnels are in research preview and need an access request. They are also available only on the Claude API. Claude Managed Agents itself is in beta.